Up to 28 days of a team's Claude activity can be examined in one request, with results delivered within a few hours. The admin making the request names the team, sets the time range, chooses among chat, Claude Code, or Cowork as the products covered, and can add questions to be answered. This is how smart reports work, the Enterprise feature that Anthropic put into beta on September 10, 2026.